**Q: To hook a Claude Managed Agent up to an AG-UI frontend the way the copilot-kit-ag-ui quickstart does, I assume I have to copy its event-translation code into my project?**

A: There is none to copy. The copilot-kit-ag-ui quickstart in anthropics/claude-quickstarts contains no bridge code of its own. It relies on the npm package `@ag-ui/claude-managed-agents`, the upstream adapter that does the whole translation between Managed Agents and the AG-UI protocol.

The adapter maps one AG-UI thread to each managed session and provides live text previews through event delta streaming. Tool activity comes through as `TOOL_CALL_*` events and thinking as `REASONING_*` events. It also interrupts on disconnect and applies a per-turn time cap.